A deputy general counsel oversees several attorneys who interview employees in very different kinds of inquiry. She wants to know whether the warning given before interviews gets tracked regardless of the case type.

It appears on every template in the internal-investigation skill of the employment-legal plugin, in Anthropic's claude-for-legal repository. All four sources checklists that Claude generates from end with Upjohn warning documentation. It is item 11 on the HR, financial misconduct and executive misconduct checklists, and item 10 on the whistleblower checklist.

The HR template spells out what the item means, which is confirming that interviews were preceded by Upjohn warnings and documented:

```yaml
  - id: 11
    source: "Upjohn warning documentation — confirm interviews were preceded
             by Upjohn warnings and documented"
    status: open
    notes: ""
```

The other three simply read "Upjohn warning documentation". When data is added to a matter later, Upjohn warning confirmation is one of the data types the skill recognizes.